The Operations plugin, home of the `/status-report` command, is designed primarily for Cowork, Anthropic's agentic desktop application. It works in Claude Code as well. Installation takes two commands run in order: the first adds the anthropics/knowledge-work-plugins marketplace, and the second installs the plugin from it.

```bash
claude plugin marketplace add anthropics/knowledge-work-plugins
claude plugin install operations@knowledge-work-plugins
```